# How to move around the Claude Code VS Code extension by keyboard

**1. Put focus on Claude.** Several shortcuts in the Claude Code extension for VS Code work only while Claude is focused. From the editor, run **Focus Input** to move to the prompt box. The command toggles, so running it again returns you to the editor.

| Command | Mac | Windows | Linux |
| :- | :- | :- | :- |
| Focus Input | `Cmd+Esc` | `Alt+Y` | `Ctrl+Esc` |
| Open in New Tab | `Cmd+Shift+Esc` | `Shift+Alt+Y` | `Ctrl+Shift+Esc` |

**Open in New Tab** starts a new conversation in an editor tab. The two Windows shortcuts need extension version 2.1.335 or later, and they remain the ones to use when the Windows VS Code window is connected to WSL, an SSH host or a dev container.

**2. Step between your prompts.** With Claude focused, press `Cmd+Option+Up` or `Cmd+Option+Down` (Mac), or `Ctrl+Alt+Up` or `Ctrl+Alt+Down` (Windows/Linux). These run **Go to Previous Prompt** and **Go to Next Prompt**, which require Claude Code v2.1.339 or later and the **New Look** design setting turned on.

**3. Hide or show tool activity.** **Toggle Focus View** (v2.1.221 or later) uses `Ctrl+Option+F` on Mac and `Ctrl+Alt+F` on Windows/Linux. The chat panel must be visible.

**4. Reach the latest item.** **Focus Last Message** (v2.1.268 or later) sends keyboard focus to the newest chat panel message or to a waiting permission prompt.

**5. Run a command by name.** Most commands are in the Command Palette. Open it with `Cmd+Shift+P` (Mac) or `Ctrl+Shift+P` (Windows/Linux) and type "Claude Code".